Your Anthropic account team is the contact for requesting access to self-hosted Claude Managed Agents. Check first whether a request is needed: a Claude Console organization that you belong to may already have access. If it does, sign in to the Claude Console at https://platform.claude.com and switch to that organization.